**`run_prompt(test_case)`**

`run_prompt(test_case)` is the Python function that handles individual prompts in the evaluation pipeline of the Claude Academy course "Building with the Claude API". It inserts the test case's `task` value into a prompt template, adds that prompt to an empty message list with `add_user_message`, passes the list to `chat`, and returns Claude's output. Both `add_user_message` and `chat` are helper functions from the course. The template is deliberately simple and contains no formatting instructions.

```python
def run_prompt(test_case):
    prompt = f"""
Please solve the following task:

{test_case["task"]}
"""
    messages = []
    add_user_message(messages, prompt)
    output = chat(messages)
    return output
```